**I don't care about progress output. How do I get just the last answer from a Managed Agents session?**

Stream the session's events, overwrite a variable each time an `agent.message` event carries non-empty text, and stop at `session.status_idle`. Whatever the variable holds at that point is the final answer. With the Python SDK's beta API:

```python
def text_of(content):
    return "".join(b.text for b in content or [] if b.type == "text")

answer = ""
with client.beta.sessions.events.stream(session.id, betas=BETAS) as stream:
    for ev in stream:
        match ev.type:
            case "agent.message":
                if text := text_of(ev.content).strip():
                    answer = text
            case "session.status_idle":
                break
print(answer)
```

`session` is the session you already sent a question to, and `BETAS` holds the beta flags. The non-empty check keeps a message with no text from wiping out the answer you saved. All other event types are ignored.